**Dormant accounts, unused admin keys, and overprivileged users**

Identity risks such as a dormant account, an unused admin key, or an overprivileged user can be detected, and fixed in order of severity, when Claude user activity is viewed together with identity platform, SaaS, and cloud signals. That unified view is the purpose of Okta's Claude Compliance API integration, which places Claude usage in Okta Identity Security Posture Management. Access is limited: a beta is described as coming soon for select customers, who need that Okta product plus one of Anthropic's Claude Enterprise or Claude Platform.